**`redacted-by-agent-proxy`**

`redacted-by-agent-proxy` is the text a Claude Tag self-hosted Agent Proxy (public beta) can be set to put in place of a header or query value in its check, the request description sent to Anthropic before forwarding. The host and your request hook, which inspects requests on the proxy's machine, still get the real value. Query value redaction is best effort. The settings don't cover request paths or GitHub traffic the proxy relays to Anthropic. Forwarded requests are unchanged, so in a request to one of Anthropic's own hosts the real values still reach Anthropic or the provider serving the site.